**Making an OAuth `state` value work only once**

To stop an OAuth `state` value (the random token that guards against Cross-Site Request Forgery) from being accepted a second time, an app has to remove it from the session as soon as the check passes. The code below compares correctly but never cleans up:

```javascript
if (state === req.session.oauthState) {
  // State remains in session - can be reused!
}
```

Adding `delete req.session.oauthState` inside that block fixes it. This error appears under the name "Reusing State" among the common mistakes in the OAuth skill of the partner-built Zoom plugin, found in Anthropic's knowledge-work-plugins repository on GitHub.